A genealogy site lets members merge family-tree exports with Claude's help, often over several evenings. Its developer has two questions: how much machine does the job get, and must the working files be rebuilt each visit?

With the Claude API's code execution tool, a sandboxed container where Claude runs code, each container has 1 CPU, 5 GiB of RAM and 5 GiB of disk. Merges should be sized to fit those limits. A container persists for 30 days and can be reused across requests, which keeps its files available. Save `container.id` from a response and pass it as `container` later, as in this Python SDK call:

```python
response = client.messages.create(
    model="claude-opus-5-6", max_tokens=16000, messages=messages,
    tools=[{"type": "code_execution_20260120", "name": "code_execution"}],
    container=saved_container_id,
)
```

A later response may carry no `container`, so keep the ID already saved.